The Code with Claude session "Building AI-native: Inside the stacks powering Cognition, Gamma, and Harvey" covered four subjects. The conversation dealt with multi-agent orchestration, with MCP in production, with autonomous agent design, and with the tradeoffs that each team had worked through along the way. Its participants were the three teams named in the title, each of which builds AI-native products.